A weather-routing service for sailors shows one banner, "The agent is down", for any server-side failure. Skippers give up at once, although some of those requests only needed a later attempt.

Claude Managed Agents (beta) documents two error types in the 5xx range, and they mean different things. HTTP 529 carries `overloaded_error`: the service is temporarily overloaded, and the response to it is a retry with backoff, meaning a wait before trying again. HTTP 500 carries `api_error`, which reports that an internal server error occurred.

The routing service can therefore split its handling. On 529 it shows "Busy, trying again" and retries with backoff in the background. On 500 it logs the top-level `request_id` from the error body, because including that ID in a report lets Anthropic trace the request end-to-end. Both type names are found in the inner `error.type` field.